**A new team name that the tag key won't take**

Say a `team` tag key is limited to the values on its list, and a script sets `robotics` on a project although that value isn't active on the list. The request is rejected. Adding `robotics` to the list solves it, unless the value is archived, in which case restoring it is an owner's job. The Claude Admin API's project tags beta reports this situation as a `400` error with the code `tag_value_not_on_list`.